The Financial Dashboard is an example use case in the UI State and Components Specification, a design spec for the email agent demo in anthropics/claude-agent-sdk-demos. Its state ID is `financial_dashboard`. Three components render it: `spending-chart.tsx` (line or bar chart of monthly expenses), `category-breakdown.tsx` (pie chart by category) and `transaction-table.tsx` (sortable table). The actions are `add-expense.ts`, `categorize-expense.ts` and `export-financial-data.ts`, which exports to CSV. The listener `finance-email-tracker.ts` auto-extracts data from receipts and invoices. The TypeScript template starts empty:

```typescript
initialState: {
  expenses: [],
  income: [],
  categories: {},
  monthlyTotals: {}
}
```